`display: "summarized"` is the thinking setting that returned readable thinking summaries from Claude Fable 5 and Claude Mythos 5, launched June 9, 2026. It had to be requested, because `thinking.display` defaulted to `"omitted"` on both models. That default matched Claude Opus 4.8, Claude Opus 4.7, and Claude Mythos Preview. Whichever value was chosen, the raw chain of thought was never returned by Claude Fable 5 or Claude Mythos 5.